Setting only the Sealed Safety Data destination isn't always enough when you attach a customer-owned Amazon S3 bucket under Enterprise Frontier Safeguards (beta). The Claude Admin API can refuse an update that carries `safeguards_storage` without `inference_data_privacy.transcripts_storage`, and both then have to travel in one request. That refusal is `transcripts_storage_required`. The API can also refuse when the user profile of the bucket differs from that of the workspace, including when only one of them has a profile. The error's `message` says what to do, and the code is `storage_profile_mismatch`.